**Buttons in the Cowork web fetch prompt**

The web fetch prompt appears when Claude asks to fetch a link in a Cowork task on your computer. It has these choices:

- **Allow once**: Claude fetches this link.
- **Deny**: Claude doesn't fetch this link and continues without the page.
- **Allow all for this website**: also covers later links to the same host name in this task, until Claude Desktop restarts. Some prompts don't have this button.

These are the choices in the latest Claude Desktop. Earlier versions and cloud tasks can differ, and not every account has the prompt.